Scope is a field in the Claude Console's Create key dialog for an Anthropic API key. A key scoped to the whole organization needs an extra header on its requests. Because the Claude Academy course "Building with the Claude API" does not send that header, it has learners set Scope to Default workspace.